Ravi, a mobile developer, opens an old Claude project to check whether its code snippets still matter. They belong to a prototype his team dropped, and he decides on the spot that the whole project can go. He is about to head back to his project list to look for a remove option there.

He can delete it from where he is. Inside the project, he clicks the three dots ("..." button) next to the star icon, selects "Delete," and confirms in the pop-up by clicking "Yes, delete." There is one exception: if the project is archived, the delete option won't appear until he unarchives it. And if he thinks he may want to refer to the prototype later, archiving is the better choice, as it keeps the conversations accessible.